**A one-word edit for proxy-authenticated TypeScript clients**

If a proxy attaches the Claude API credential and your TypeScript code holds none, check how the client declares that before upgrading `@anthropic-ai/sdk` to 1.0.0. Nulling the old key header worked in v0 and is not accepted in v1.

```typescript
// Before (v0 only)
new Anthropic({ defaultHeaders: { "X-Api-Key": null } });

// After (v1)
new Anthropic({ defaultHeaders: { Authorization: null } });
```

Clients that were already written the second way need no edit, because v0 and v1 both take `Authorization: null`.